The Zoom Video SDK for web is supported on Chrome 80+, Firefox 75+ and Safari 14+, according to the Video SDK web troubleshooting guide in the partner-built Zoom plugin (anthropics/knowledge-work-plugins). Browser compatibility is the sixth and last item on that guide's quick diagnostic checklist, so a developer whose integration misbehaves is asked to compare the user's browser against these three minimum versions.